**Q: I added a user profile ID from my Claude API organization to a request on Claude in Microsoft Foundry (hosted on Anthropic) and got a `400`. I sent it as a header. Wrong place?**

The place is right if the header is `anthropic-user-profile-id`, which is where Anthropic-hosted Foundry deployments take the ID that attributes a request to an end customer. Check whether your organizations are linked. Until the organization holding your Foundry resource is linked to the one that creates your user profiles, a request carrying the ID of a profile from your Claude API organization returns a `400`. Your Anthropic account team sets up that link and confirms it. Start sending the header once the link exists.